A team that wants its automated pull request reviews to cover security, performance, accessibility or documentation quality can add agents or checks for those areas. The way to do so is to change the tasks given to the review agents, either by adding new ones or by modifying those already defined. In Anthropic's Code Review Plugin, which provides the `/code-review` command, that edit is made in the file `commands/code-review.md`.